**Moving a deployment update from one platform to another**

A developer who ports a Managed Agents deployment update between `api.anthropic.com`, Claude Platform on AWS and Google Cloud (Anthropic managed) can leave the JSON payload untouched. These three headers also stay as they are:

```bash
-H 'Content-Type: application/json' \
-H 'anthropic-version: 2026-10-21' \
-H 'anthropic-beta: managed-agents-2026-04-01'
```

Two things need rewriting for each platform: the address and the way the request proves its identity. The AWS example needs one more piece, the `anthropic-workspace-id` header. In every case the operation being called is the beta Update Deployment endpoint, `POST /v1/deployments/{deployment_id}`, which edits a deployment (an agent configured to run autonomously).